**Am I right that the stock questions in Claude Enterprise in-app surveys are mostly about collecting bug reports?**

No, the default questions focus on value. In-app surveys are short cards that ask an organization's members how Claude is helping them, and the defaults follow that purpose. One example asks for the most valuable thing the person has done with Claude recently. Another asks what would break or slow down first if the team lost access tomorrow.

Those defaults are a starting point. If they don't match what your organization wants to learn, an admin can change questions or remove them.